The title page of `FDA-Clinical-Protocol-Template.md`, part of the clinical-trial-protocol skill in Anthropic's anthropics/healthcare repository, is a set of fields to fill in. They are the title, the Protocol Number, the National Clinical Trial (NCT) number if one is available, the Principal Investigator, and the IND/IDE Sponsor if applicable, where IND is Investigational New Drug and IDE is Investigational Device Exemption. After those come the funding National Institutes of Health (NIH) Institute or Center (IC), the Version Number in the form `v.<x.x>`, and the date.